Turning off Claude Code Remote Control on one particular device is done with the `disableRemoteControl` setting, but no per-device managed settings key exists for cloud sessions. For an organization-wide switch covering either feature, Team and Enterprise plans rely on an Owner, who turns each on or off in Claude Code admin settings (https://claude.ai/admin-settings/claude-code).